Mornings are rushed for Owen, a nonprofit director whose first call often begins minutes after he sits down. He discovers unread attachments and missing rooms only when it's too late to fix them.

Running his prep the evening before solves this. Claude in Chrome, the extension that lets Claude read Google Calendar and Gmail in his browser, can review tomorrow's meetings, and scheduling that prompt for every evening means he starts each morning with prep already done. In Claude Desktop he creates a scheduled task containing a prompt such as "Look at my calendar and help me get ready for tomorrow," adds a line asking Claude to use Claude in Chrome, and sets the task to require his computer. It works only while the computer is awake, with Claude Desktop and Chrome open, and he must be logged into Google Calendar and Gmail.